Priya runs IT for a game studio that is retiring an old build machine on Friday, and she wants staff to stop starting Claude Desktop Code sessions on it over SSH. The control is `sshHostAllowlist`, the list of hosts that Claude Desktop's SSH remote sessions may reach, but she should warn people before she removes the machine.

Once a device applies a list that no longer allows the host, Claude Desktop refuses new sessions on it and new connections to it. Within minutes, it also ends the sessions and terminals running there and discards messages that haven't been sent. Allowing the host again doesn't bring them back, and an empty list (`[]`) ends them on every host.

Versions before Claude Desktop 19.28495.1 don't stop a session that is already running. Claude Desktop also ends nothing where it can't be sure of the list, such as one that the user applied locally.